# Code review: treating a leaf index as proof of commitment

This review covers a Python helper that processes Access Transparency events from the Compliance API's Activity Feed on Claude Platform. The helper is meant to flag events that are committed to the organization's transparency log (beta), the signed append-only record Anthropic keeps of those events.

```python
def summarize(event):
    committed = "transparency_log_leaf_index" in event
    return {
        "committed": committed,
        "verified_workspace": event.get("workspace_uuid"),
    }
```

**Comment 1: `committed` is not verified.** The reasoning behind this line is understandable. An event that becomes eligible for the feed is appended to the log first, as a leaf, and served on the feed afterward. A leaf is a deterministic serialization of the event's documented fields. Even so, `transparency_log_leaf_index` only gives the event's position in the log, counted from zero. It is a pointer and carries no cryptographic evidence. Always verify inclusion before marking an event as committed.

**Comment 2: use an inclusion proof.** An inclusion proof shows that a specific event sits at its position under a checkpoint, the signed statement of the log's origin, size, and root hash. Set `committed` from the result of that verification.

**Comment 3: rename `verified_workspace`.** No leaf version includes `workspace_uuid`, so no proof covers it, even when inclusion succeeds. The same caution applies to fields added to events in the future: they gain coverage only once a leaf version includes them. Keep the value if it is useful, but label it as unverified.

**Comment 4: history is never checked.** The log offers a second proof that this module ignores. A consistency proof shows that a later checkpoint extends an earlier one you saved purely by appending, with nothing removed or changed. Add a step that stores the last verified checkpoint and checks the next one against it.